**Two places to look up Claude API data handling**

Questions about how Anthropic handles Claude API data lead to one of two references. When the question concerns standard retention with no special arrangement, the answer is on privacy.claude.com, in either the commercial or the consumer data retention policy. When it concerns which API features a particular arrangement covers, the answer is in the feature eligibility table. That table addresses the three arrangements on offer: Legacy ZDR (legacy zero data retention), HIPAA readiness and Enterprise Frontier Safeguards, abbreviated EFS ZDR and currently in beta.